A Cowork session that ran in the cloud, a Claude Tag session that began in Slack, and a session in the new projects experience are all retrieved from the same place in Anthropic's Compliance API: the remote session endpoints. The last two kinds have beta coverage. No additional credential is needed beyond a Compliance Access Key holding `read:compliance_user_data`. Sessions on users' machines or in Claude add-ins belong to the other family, the local session endpoints.